Marta administers Claude for an architecture firm. A team lead tells her that a specification sheet has vanished from one of their Claude projects, so she writes a script to list recent removals by name. The name column comes back empty.

The Compliance API activity feed, `GET /v1/compliance/activities`, records each such removal as a `claude_project_document_deleted` activity (object `ClaudeProjectDocumentDeleted`):

```
GET /v1/compliance/activities?activity_types[]=claude_project_document_deleted
```

Her empty column is expected. The `filename` field on this activity is deprecated and no longer populated, and once the document is deleted its name can't be looked up. The record does tell her where the removal happened: `claude_project_id` holds the tagged ID of the project the document was deleted from, such as "claude_proj_01HX...". Marta drops the name column and groups removals by `claude_project_id`, listing each `claude_project_document_id` beneath it.